# Design note: storing tool inputs and results from Messages tool runner spans

**Context.** Our Python application runs its own tools through the Anthropic SDK's Messages tool runner, which emits an OpenTelemetry span named `anthropic.custom_tool_use <tool>` for each use of a tool that the application defines. We want a table of tool calls for debugging.

**Input column.** The source is `gen_ai.tool.call.arguments`, a Content attribute. It holds the tool use's `input` serialized as a JSON string in OpenTelemetry's `ToolCallArguments` schema.

**Result column.** `anthropic.tool_result.content`, also a Content attribute, holds the tool result's `content` that goes back to the model, error results included. It is a JSON string containing an array of content blocks. When a tool's `content` is a plain string, the array has a single `text` block. One parser can also handle Claude API spans: on the Messages API, a server tool result that is one object, such as a `code_execution_result`, arrives wrapped in an array. The column must allow nulls, because a Managed Agents span for a failed MCP server connection omits it.

**Definition columns.** SDK spans alone supply `gen_ai.tool.type` (`function`) and `gen_ai.tool.description`, the text from the tool definition. An empty description produces no attribute.

**Conversation key.** In the Messages tool runner, `gen_ai.conversation.id` exists only if we pass the `conversation_id` option, so we pass it on every run. Teams in other languages use `conversationId` (TypeScript, Java, PHP), `ConversationId` (C#) or `option.WithOpenTelemetryConversationID()` (Go). The API's tool spans for a Messages API request won't have this key, while in Managed Agents it holds the session thread ID.